A cloud administrator, Ingrid, has an AWS access key ID, a secret access key and a session token in her shell. A colleague's snippet for saving an MCP server token expects `$ANTHROPIC_API_KEY`, which she doesn't have. On Claude Platform on AWS, the example for creating a vault credential in the Managed Agents beta authenticates with AWS SigV4 request signing rather than an Anthropic API key:

```bash
curl https://aws-external-anthropic.$AWS_REGION.api.aws/v1/vaults/$VAULT_ID/credentials \
    -H 'Content-Type: application/json' \
    -H 'anthropic-version: 2026-10-21' \
    -H 'anthropic-beta: managed-agents-2026-04-01' \
    --aws-sigv4 "aws:amz:$AWS_REGION:aws-external-anthropic" \
    --user "$AWS_ACCESS_KEY_ID:$AWS_SECRET_ACCESS_KEY" \
    -H "x-amz-security-token: $AWS_SESSION_TOKEN" \
    -H "anthropic-workspace-id: $ANTHROPIC_AWS_WORKSPACE_ID" \
    -d '{
          "auth": {
            "token": "bearer_exampletoken",
            "mcp_server_url": "https://example-server.modelcontextprotocol.io/sse",
            "type": "static_bearer"
          },
          "display_name": "Example credential",
          "metadata": {
            "environment": "production"
          }
        }'
```

Three pieces handle authentication. `--aws-sigv4` tells curl to sign the request using the region and `aws-external-anthropic`. `--user` supplies the access key ID and secret access key, joined by a colon. The `x-amz-security-token` header carries her session token.